The plugin-settings skill belongs to the plugin-dev toolkit, a set of skills for building Claude Code plugins in the GitHub repository anthropics/claude-plugins-official. Among its examples is a file named `example-settings.md`, which supplies four templates for plugin settings files. They are titled Basic Configuration, Advanced Configuration, Agent State File and Feature Flag Pattern. Each template shows a complete markdown file, stored under a project's `.claude/` directory with a name ending in `.local.md`, that combines YAML frontmatter with a markdown body.